**Fetching objects first in a sandboxed partial clone**

A partial clone with a Bash sandbox configured fetches its git objects up front, instead of letting git pull them in on demand. Claude Code adopted this order on October 22, 2026, with release 2.1.309, which also stopped on-demand object fetching in ordinary clones. The operations affected in both cases were creating a git worktree and reusing an existing one.